When a subscriber runs out of included usage, Kwame's editor plugin shows everyone the same "buy more" message, including people who are unable to buy anything for their account. He wants wording that fits each person.

The TypeScript Agent SDK supplies two booleans on `SDKRateLimitEvent` (`type: "rate_limit_event"`) when `rate_limit_info.errorCode` is `"credits_required"`, meaning a claude.ai subscription has exhausted its included usage. `canUserPurchaseCredits` indicates whether the authenticated user can buy credits for the account. `hasChargeableSavedPaymentMethod` indicates whether a saved payment method is on file. Both fields and `errorCode` are absent on rate-limit events that are not credits-required rejections, so Kwame checks `errorCode` first. They require Claude Code v2.1.181 or later.

```typescript
import { query } from "@anthropic-ai/claude-agent-sdk";

for await (const message of query({ prompt: "Explain this module" })) {
  if (message.type !== "rate_limit_event") continue;
  const info = message.rate_limit_info;
  if (info.errorCode === "credits_required") {
    console.log(info.canUserPurchaseCredits, info.hasChargeableSavedPaymentMethod);
  }
}
```